To show an agent's words on screen before the model request completes, a developer using Claude Managed Agents has to send one required beta header, `managed-agents-2026-04-01`. No platform or model offers this capability outside beta. It is a beta feature through the Claude API, through Amazon Bedrock, through Claude Platform on AWS, and through Claude Models on Google Cloud (Anthropic managed), whichever model the agent runs. The name of the capability is event deltas.